To keep two untrusted workloads apart on Claude Models on Google Cloud (Anthropic managed) while self-hosting sandboxes for the Claude Managed Agents beta, a developer might first try one workspace for each. That arrangement doesn't restrict the worker, whose IAM role covers all workspaces within a project. The separation that works sits one level higher: one Google Cloud project per untrusted workload.